An issuer URL for an Okta authorization server, as used in Claude API Workload Identity Federation (WIF), follows one pattern:

```
https://<your-domain>.okta.com/oauth2/<auth-server-id>
```

The `<your-domain>` placeholder is the organization's Okta domain, and `<auth-server-id>` is the ID of the authorization server. Okta's built-in default server fits the same pattern, with the path `/oauth2/default`.